**What comes back after archiving an environment in the Claude API**

A successful archive call responds with the environment resource itself. Cloud and self-hosted environments do not get separate response types here, since the Claude API describes both with a single unified Environment resource. That resource is named `BetaEnvironment`, and it is the declared return value of Archive Environment, the beta endpoint reached with `POST /v1/environments/{environment_id}/archive`.